**Nested objects in Access Transparency leaves: what shape, and what if they're missing?**

Anthropic's transparency log (beta) has two nested objects per leaf, each with a fixed key set when the Activity Feed event carries it. `actor` holds exactly `type` and `email_address`. `resource_details` holds exactly `type`, `id`, and `parent`. Both `actor.email_address` and `resource_details.parent` are always `null`, so a served `{ "type": "message", "id": "msg_01HXAMPLE12345678" }` becomes:

```json
{"id":"msg_01HXAMPLE12345678","parent":null,"type":"message"}
```

When the event omits either object or serves it as `null`, the entire value in the leaf is a bare `null`, as in `"resource_details":null`. Don't expand it into an object whose keys are all `null`. Expect this case often, because many access events carry no `resource_details`.